**Replacing Modal and BioNeMo connections in Claude**

Someone who ran work on Modal from the Claude Science app keeps their account, images and data, but must set up the connection again in Claude using the new Modal plugin in the Claude Directory. The same directory offers a new NVIDIA BioNeMo NIM plugin to replace the app's BioNeMo NIM connection. Installing packages through a mirror remains possible in the virtual machine on your own computer, although the mirror settings saved there for the app don't transfer.